**Predicting prompts from a piece of Claude's code**

To work out which calls in Claude's JavaScript will stop for your approval, ask what the current mode would do with each call on its own. Outside auto mode, Claude Code's experimental Code Mode shows a prompt for every tool call in the code that the mode would prompt for, so one piece of code can produce several prompts. This per-call behavior belongs to all permission modes except auto mode, such as Manual and `acceptEdits`.